# Recording a Batch of CAD Variants in design-space-explore

Anthropic's Claude for Manufacturing plugin includes a skill called `design-space-explore`, which generates variants of an engineer's existing Autodesk Fusion model by changing its parameters. A design space is the range of possible designs bounded by what a team may vary and what the part must satisfy. Steps 5 and 6 of the skill's workflow turn the generated geometry into a record that can be evaluated.

Step 5 is measurement. For each variant, the skill captures the parameter values, the mass, the volume, the bounding box and any other property the Fusion model computed. One rule governs the gaps: "A property the model could not compute is absent, not zero." A variant with no mass reading is unmeasured, which is different from being massless. If the missing reading were reported as zero, that variant would win outright on a weight criterion where lower is better.

Step 6 assembles the measurements into a variant manifest, the handoff record defined in `shared/contracts/variant-manifest.md`. Its shape is exactly the one that the plugin's `trade-study-report` skill consumes. The manifest records which parameters were varied and the result of the parametric check, which tests whether those parameters actually drive the geometry. It then holds one row per variant, giving the ID, parameter values, computed properties, status and document reference.

Rows are kept even when there is no usable geometry behind them. A variant that failed or was skipped stays in the manifest and is never dropped. The skill's reasoning is that a dropped row cannot be told apart from a variant nobody considered, so the trade study would report a narrower design space than the one the team actually explored.